`GOMEMLIMIT` sets the memory limit of the runtime of Claude Code's self-hosted Agent Proxy, with a value such as `2GiB`. It has no default. The variable also affects capacity. The proxy serves at most 1024 connections at once, and when `GOMEMLIMIT` is set it serves at most one connection for each 4 MiB of the limit. At `2GiB`, that works out to at most 512 connections.

```bash
export GOMEMLIMIT=2GiB
```